**Q: New to this. Where do I download the installer for the MCP Inspector? I want to test my MCP server with it.**

No installer is needed, and you don't install the Inspector ahead of time. Node.js includes a command called `npx`, which downloads the MCP Inspector and starts it in a single step. For a Python MCP server, run this in the virtual environment that has the MCP Python SDK:

```bash
npx @modelcontextprotocol/inspector python path/to/server.py
```

The thing to check beforehand is Node.js itself. The Inspector requires a recent Node.js version, and the Inspector's documentation lists which one, so compare your installed version against that.